**I'm on Claude Platform on AWS and remember the `/claude-api` skill in Claude Code dropping down to curl or the SDK. Is that still how it works there?**

No, that behavior was replaced. Claude Code 2.1.304, which came out on October 19, 2026, updated the `/claude-api` skill to use the `ant` CLI on Claude Platform on AWS. Before that update, the skill fell back to the SDK or curl on that platform. If you still see the fallback, run `claude --version` and check whether your installation is older than 2.1.304.